`ant --help` prints the list of resources that the Anthropic CLI offers for the Claude API. A resource is the first word after `ant` in a command, such as `models` or `messages`. Once you have chosen a subcommand, the same flag placed at the end of it shows the flags which that subcommand takes.

```sh
ant --help
ant messages create --help
```